Lucía tried to change two git settings for her company's clone and cleanup scripts, yet neither took effect, and a warning appeared at startup. She had announced two entries but defined only the first.

On v2.1.280 or later, the Claude Code self-hosted runner (public beta on Team and Enterprise plans) fixes certain git settings for its `checkout` and `post-session` lifecycle hooks. A `GIT_CONFIG_KEY_n`/`GIT_CONFIG_VALUE_n` pair exported in the runner's environment replaces the runner's value for the same key. Number the pairs from `0` and set `GIT_CONFIG_COUNT` to how many there are:

```bash
export GIT_CONFIG_COUNT=2
export GIT_CONFIG_KEY_0=core.hooksPath
export GIT_CONFIG_VALUE_0=/opt/git-hooks
export GIT_CONFIG_KEY_1=commit.gpgsign
export GIT_CONFIG_VALUE_1=false
```

When the last pair that the count announces is missing, the runner ignores all of your pairs and logs a `[runner:warn]` line at startup.